**How do I tell which organization a posture read targeted?**

*We have several linked organizations and one script that pulls Security posture results for each through the Compliance API. Looking at the `compliance_api_accessed` activities, where do I find which one was read?*

Look at the activity's `url` field, which names the organization read. Each call to the Security posture endpoint reads one organization, identified by its UUID in the request path:

```
/v1/compliance/organizations/{organization_id}/security_posture
```

Use `url` to match each activity to its target. Don't rely on `organization_uuid` for this job, because that field is `null` when the request used a key for the parent organization, the kind of key that can name any linked organization.